A small team that wants to see what its Claude Managed Agent is doing gets two things from the start: the Console's session list and session viewer, and a generated agent-overview page. A tailored interface, such as graphical output or a results viewer, can be built by Claude Code in a follow-up session when it fits, but it is planned for v1, not v0. A founder working alone in a terminal needs only the launch scripts with `ant` or curl. Anthropic's launch-your-agent skill draws these distinctions at interview question 8.